**Authorizing a FHIR client when no user is present**

An automated system has no user to log in, so it begins by signing a JWT assertion. In the Python example from Anthropic's Claude for Healthcare plugin, both `iss` and `sub` carry the client ID, `aud` is the token endpoint, `exp` is 300 seconds after the current time, and `jti` is a UUID. The signing call is:

```python
assertion = jwt.encode(claims, PRIVATE_KEY, algorithm="RS384")
```

The fhir-developer skill's `smart-auth.md` presents this as step one of SMART Backend Services authorization.